Cache writes and cache reads are billed separately when prompt caching is used with Claude Haiku 4.5. A 5-minute cache write costs $1.25 per million tokens (MTok), and a 1-hour cache write costs $2 / MTok. A cache read costs $0.10 / MTok, equal to 10% of the model's $1 base input price. That 10% share does not hold for every Claude model, since some have lower read percentages.